The Claude mobile apps support two usage credit actions where in-app purchases are available: buying credits and setting a spend limit. Usage credits are what let Pro, Max, and Ultra subscribers continue at pay-as-you-go rates after reaching plan limits. This in-app option also serves people who bought their paid plan through the App Store or Play Store. Auto-reload, which buys more credits when the balance falls below a set threshold, is only available on the web.